**What should my Claude Code plugin's hook do if the user never created a settings file?**

Follow the example in plugin-dev's plugin-settings skill: check for the file first and leave quietly if it is missing. A hook can read the plugin's settings from `.claude/<plugin-name>.local.md`, and the sample bash script opens with this guard:

```bash
# Check if plugin is configured
if [[ ! -f ".claude/my-plugin.local.md" ]]; then
  exit 0  # Not configured, skip hook
fi
```

The test `[[ ! -f ".claude/my-plugin.local.md" ]]` is true when the file does not exist. In that case the plugin counts as not configured and `exit 0` skips the rest of the hook. Only when the file is present does the script go on to read the settings.